**The model-visible clock and prompt caching**

A clock shown to the model is elapsed-time text, such as "elapsed 12s / 60s", placed in an agent's messages on the Claude API. It is added to the newest message only. Clocks written on earlier turns stay where they are, so the cached prefix (the start of the prompt that prompt caching avoids reprocessing) still matches on the next request. The clock is a signal and enforces nothing. For cases where the model doesn't respect it, the application defines a timeout in its own code.